**Link to the Claude Mythos 5 safety evals?**

Go to https://www.anthropic.com/claude-fable-5-mythos-5-system-card. That address on anthropic.com hosts the system card, the document in which Anthropic describes its safety evaluations and deployment decisions for the model.

Both model names appear in the URL because the card covers Claude Fable 5 and Claude Mythos 5 jointly, so the link is the same whichever of the two you are looking into. Take care not to confuse it with the launch announcement, which has a similar address: https://www.anthropic.com/news/claude-fable-5-mythos-5. The one ending in `-system-card` is the one with the evaluations.